A freshly created Deal Desk session stays idle until its first `user.message` event arrives, at which point it switches to running. In Anthropic's Claude Managed Agents workshop, the chat input sends its text to `app/api/steer/[id]/route.ts`, and participants write the code there (TODO 3) that turns the request body into either a `user.message` or a `user.define_outcome` event. Both kinds of event are appended to the session with the same SDK method, `client.beta.sessions.events.send()`.